Supplying a token yourself is one way to give an agent access to a protected MCP server. Self-hosted Claude Managed Agents offers another: the server gets an OAuth access token per agent from the authorization server that guards the MCP server, such as a ticketing server at `https://mcp.example.com/tickets`. This capability is called workload authorization grants, abbreviated WAG. It's one part of agent identity, and it's a beta feature.